Two subsidiaries of a travel company each run a trip-planning chatbot on the Claude API. They have separate organizations but send the same long system prompt, character for character. A developer hopes that whichever subsidiary sends it first will make later requests cheaper for the other.

Prompt caching, which lets the API resume from a previously processed prompt prefix, does not cross that boundary. Different organizations never share caches, even when their prompts are identical. Each subsidiary should opt in with `cache_control` in its own Messages API requests and expect its own cache writes, reported in `cache_creation_input_tokens`. Later matching requests from that same organization can then produce reads, reported in `cache_read_input_tokens`. On the Claude API those requests must also come from the same workspace, because caches there are isolated per workspace too.